**Q: Surely a Console Admin API key can remove members through the Claude Admin API? It has "admin" in the name.**

Not by default. In a Claude Console organization, removing a member (`DELETE /v1/organizations/users/{user_id}`) is a sensitive action: an Admin API request that can change who has access, weaken the organization's protections, or move its data. Out of the box, no type of API key can perform those, admin keys included, and the request fails with a 403 and the error code `api_key_sensitive_actions_disabled`.

Send an access token with the `org:admin` scope instead. Such a token is short-lived, so a leak does less harm. Unset `ANTHROPIC_API_KEY` as well, because the SDK and the `ant` CLI send the key when both credentials are set.